The `tools` array in a Claude API conversation that uses preserved thinking is append-only, because replayed `thinking` blocks verify against what came before them. To add a late tool, append it with `defer_loading: true`, which is safe only while the tool is unreferenced, and announce it with a `tool_addition` in an appended system message. To withdraw one, send a `tool_removal` block and leave the definition in the array; answer any later call with an ordinary "not available" error. Appending a regular tool or deleting a definition causes the `tool_set_changed` break.